Removing the organization's search project from members' Claude accounts takes action by an Owner. Once the project has been set up on a Team or Enterprise plan, deciding to stop using it is not enough, because the feature has to be switched off by hand for the whole organization. To retire enterprise search, the Owner finds the "Ask Your Org" project and presses its "Disable" button.